**Design note: what outlives a background session's process in Claude Code**

In Claude Code's agent view (research preview, opened with `claude agents`), a background session is longer-lived than the process that runs it. A background service called the supervisor can stop and restart that process. Several releases between v2.1.195 and v2.1.202 extended what survived such a restart.

*Running shell commands.* Version 2.1.196 let background shell commands continue when the session's process was stopped, restarted, or updated, on Windows as well. The handoff has an off switch: set `CLAUDE_CODE_DISABLE_BG_EXIT_HANDOFF=1`.

*Transcripts.* A transcript could be misread as empty during a restart. Until v2.1.196 it was deleted; that release renamed it with an `.orphaned-` suffix instead. The same release gave unnamed interactive sessions a default name, such as `my-app-3f`, in session listings and in `claude agents --json`.

*The response in progress.* As of v2.1.200, opening a session that had stopped responding caused the supervisor to restart its process, and the interrupted response continued from the point where it broke off.

*Chosen names.* A name set through `/rename` or `Ctrl+R` used to revert to the dispatch-time name after the supervisor stopped and restarted the process. Version 2.1.202 made it persist.

*Stored state across versions.* In v2.1.195, an older Claude Code version stopped dropping `state.json` fields belonging to newer sessions and stopped hiding those sessions from `claude agents`. Version 2.1.200 gave the session list in `roster.json` the same protection, so sessions that a newer version started still accepted input after a supervisor restart.